On a real-estate listing site, the tracing dashboard shows no outgoing Claude calls since Tuesday's deploy, although listing descriptions are still being generated and no error was logged. That deploy upgraded the `anthropic` Python SDK to 1.x.

The cause is the SDK's switch from `httpx` to its fork `httpx2`. Libraries that observe or stub HTTP by patching `httpx` still import without complaint, but they silently stop seeing the SDK's requests, so nothing fails loudly. The affected tools include OpenTelemetry's `HTTPXClientInstrumentor`, Sentry's `httpx` integration, `respx`, `pytest-httpx` and `vcrpy`.

Since no exception points to the gap, a team using any of these should check them as part of the upgrade. Calling `httpx2.alias_httpx()`, which makes `import httpx` resolve to `httpx2` for the process, restores visibility when it runs before those libraries or `httpx` are imported.